Three cloud routes to Claude generate no `anthropic_access` events in the Compliance API. For two of them the reason is partner operation: Claude Models on Google Cloud (Google managed) and Amazon Bedrock, where each platform's own transparency controls are the ones to rely on. For Microsoft Foundry, the feature is listed as not available. The feature missing in all three cases is Access Transparency, Anthropic's audit record of its personnel viewing customer content.